AI Fluency for Scientists (beta), a Claude Academy course, recommends that each scientist set up a personal benchmark, a repeatable way to measure whether AI is getting better at the tasks they care about. The reasoning is that new models come out often and their public scores say little about one's own work. With the benchmark in place, a scientist can tell in minutes whether a new model is better at their work.